**Checking whether an elicitation answer was applied**

Getting an event back from a send-events request does not prove that a beta Managed Agents session on Amazon Bedrock used your reply to an MCP server's elicitation. The send-events response echoes each answer, applied or not, and its timestamp is null every time. Consult the event list (`GET /anthropic/v1/sessions/{session_id}/events`), which keeps just the `user.mcp_elicitation_response` that the service applied. The moment of application is recorded in `processed_at`.